A revenue operations analyst needs last quarter's won deals and their total value before a board meeting. Claude has the roi-attribution skill from the partner-built Common Room plugin, which ties rep activity to Salesforce outcomes, and the skill picks its method by the size of each bucket of opportunities.

When a bucket holds 100 opportunities or fewer, Claude makes one call and then counts and adds up the results itself:

```
properties: [stage, amount, created, close, "recordCount"]
limit: 100
```

Here stage, amount, created and close stand for the workspace's `cf_…` custom field ids. A larger bucket will not fit in that single call. For those, the skill has Claude request `recordCount` with `limit` 1 once per bucket, where a bucket is a month × stage group × type combination. Amounts then come from paging through the records while requesting only the amount field.